**What are the calls to read, edit or remove one specific memory?**

In the Claude API beta reference, a single memory is addressed by two identifiers: `memory_store_id` for the memory store it sits under and `memory_id` for the memory. All three operations share that path and differ by method:

```
GET /anthropic/v1/memory_stores/{memory_store_id}/memories/{memory_id}
POST /anthropic/v1/memory_stores/{memory_store_id}/memories/{memory_id}
DELETE /anthropic/v1/memory_stores/{memory_store_id}/memories/{memory_id}
```

Reading is the GET request, named Retrieve a Memory. Editing is the POST request, named Update a Memory. Removing is the DELETE request, named Delete a Memory. The same three methods do the same jobs for a single memory store, one level up the path.